**Q: Why does Claude Cowork ask me questions instead of just starting? It makes me think my prompt failed.**

The questions are a normal part of the process, not a sign of failure. In Claude Cowork, most non-trivial tasks start with Claude asking a clarifying question or two. That is how it resolves ambiguities about your objectives and closes gaps in context before the work begins.

The reason lies in how delegating differs from chatting. In a chat, you collaborate as you go, and context shows up turn by turn. When you delegate to Cowork, Claude goes off and returns with a completed artifact, so anything that might trip it up comes out through questions before it dives in. Answer them specifically.